Kikoff is a fintech startup that helps consumers build credit, solve liquidity needs and achieve financial security. According to Anthropic's November 13, 2026 guide for startups, it uses Claude Tag as first responder in Slack triage channels. In #deploys, Claude decides what to watch after each release and flags anything the release broke. In #alerts-ci it finds out why a build failed and proposes a fix as a draft pull request. It takes the first pass on Sentry exceptions and crashes in #alerts-sentry-backend and on tickets in #support, and in #dog-fooding it investigates what employees flag and tags the right owner.